# Self-test: beta features and release timing for Claude on AWS

Answer each question before reading the response under it.

**1. A request goes to `aws-external-anthropic.{region}.api.aws`. Which product receives it, and how does it turn on a beta feature?**
Claude Platform on AWS receives it. The request uses a Claude API path of the form `/v1/{endpoint}` and authenticates with AWS IAM (SigV4) or a Claude Platform on AWS API key. Beta features pass through with `anthropic-beta` headers, subject to some feature limitations.

**2. Does the `anthropic-beta` header work on Amazon Bedrock's `bedrock-mantle` offering?**
It does, but only for the beta features that Amazon Bedrock supports. This offering serves the Messages API at `/anthropic/v1/messages` on `bedrock-mantle.{region}.api.aws`. Its SDK client is `AnthropicBedrockMantle`, and it accepts AWS IAM (SigV4) or an Amazon Bedrock API key.

**3. Which route enables betas in the request body?**
Amazon Bedrock's `bedrock-runtime` offering does. The `anthropic_beta` field, spelled with an underscore, goes in the InvokeModel request body and covers the beta features that Amazon Bedrock supports. The API surface is Bedrock Converse / InvokeModel at `bedrock-runtime.{region}.amazonaws.com`, called with `AnthropicBedrock` or the Bedrock SDK and authenticated with AWS IAM (SigV4) or an Amazon Bedrock API key.

**4. A feature has just shipped on the first-party Claude API. Where on AWS is it likely to be usable that day?**
On Claude Platform on AWS, where features typically arrive the same day, again subject to some feature limitations. That product brings the full Anthropic platform to an AWS account, including the Messages API, Agent Skills, code execution, and beta features. Both `bedrock-mantle` and `bedrock-runtime` follow the Amazon Bedrock release schedule.